Marta maintains a Python charting library and writes changelog notes by hand each time she publishes a release. She'd like Claude to start on that job the moment the release goes out.

A Claude Code cloud scheduled task (formerly called a routine) can do this with a GitHub trigger, which starts a new session when a matching repository event occurs. Events come in three categories: Pull request, Release, and Issue. Release events cover a release being created, published, edited, or deleted. Within any category she can pick a single action, the way `pull_request.opened` names one pull request action, or react to every action in the category.

She edits the task at claude.ai/code/routines, clicks **+** in the **Trigger** row, selects **GitHub event**, and chooses the event. The Claude GitHub App must be installed on the repository. The feature is in research preview on Pro, Max, Ultra, Team, and Enterprise plans.